**Q: If I state my rules clearly enough in the prompt, Claude will follow every one of them, correct?**

Not always. When a long prompt carries many specific constraints, Claude might still violate some of them even though they are clearly stated.

Consider a request for a technical article that must not mention being written by an AI, must avoid emojis, must skip clichéd or overly casual language, and must use a professional, technical tone. The article you get back might still use emojis, mention AI authorship or sound unprofessional.

A chaining workflow, which splits the work into sequential requests, addresses this. Let Claude write the draft first, then send a second request that focuses on fixing the violations.